A marketing operations manager sees her company's engineers benefit from AI agents and wonders when departments that don't write software will see results they can measure. Boston Consulting Group (BCG) addressed this in Anthropic's 2026 State of AI Agents report. With low-value experimentation behind us, BCG forecast, 2026 will mark the shift to agents driving measurable impact on business results beyond coding. BCG distinguished two kinds of agent. Constrained agents are systems designed for specific, bounded tasks, and they produced the early successes. Autonomous agents promise more scalability and flexibility, with the capacity to change how companies operate. BCG attached a condition to that second claim: it holds if the agents are built well. For her team, the track record BCG describes so far belongs to bounded tasks.